The `Authorization` header that you configure for a remote Model Context Protocol (MCP) server, through `headers` or `headersHelper`, has no OAuth fallback in Claude Code. If the server rejects the header while connecting, you see a failed connection. There are three fixes to try in that configuration:

- Check that the token is valid for the MCP endpoint.
- If the header comes from a `${VAR}` environment variable reference, check whether Claude Code reads that variable as empty.
- Remove the header to use the OAuth flow.